**Is it a bug that Claude Opus 4.8 stopped volunteering extras? I asked for a SQL query at `medium` effort and got only the query, with no index suggestions.**

That is expected behavior. Claude Opus 4.8 adheres strictly to the level you set with the effort parameter, and the strictness is strongest at the low end. At `medium` and `low`, it scopes its work to the request and doesn't reach past it, so asking for a query gets you a query.

The benefit shows up in latency and cost. If you want index suggestions as well, make them part of what you ask for. Effort is the setting that trades intelligence against token spend, so you can also experiment with a higher level.